The status dashboard of a newsroom tool shows whether the hourly headline-digest agent ran. To fill it, a background job asks the API every minute whether anything has happened.

That polling loop is unnecessary with Claude Managed Agents (beta, header `managed-agents-2026-04-01`). A scheduled deployment, the object that launches agent sessions on a cron schedule, reports through webhook events in two families:

- `deployment_run.*` events deliver the outcome of each scheduled run: started, succeeded or failed.
- `deployment.*` events deliver lifecycle changes: created, updated, paused, unpaused, archived or deleted.

A `deployment_run.*` event carries the run ID in `data.deployment_run_id`, which the handler can pass to `GET /v1/deployment_runs/{deployment_run_id}` to fetch the record.

One gap matters during testing: manual runs emit no `deployment_run.*` webhook events. An editor who triggers the digest by hand will not see those events arrive at the dashboard.